**My MCP server just accepted a task. Do I owe the caller any message before the work is done?**

Yes. Under SEP-1686, the MCP tasks proposal created 2025-10-20, a receiver that creates a task MUST send `notifications/tasks/created`, which tells the requestor the task exists and polling can start. The task ID travels in `_meta` under the `modelcontextprotocol.io/related-task` key, and the params contain nothing else:

```json
{
  "jsonrpc": "2.0",
  "method": "notifications/tasks/created",
  "params": {
    "_meta": {
      "modelcontextprotocol.io/related-task": {
        "taskId": "786512e2-9e0d-44bd-8f29-789f320fe840"
      }
    }
  }
}
```

That requirement belongs to the experimental tasks feature of the `2025-11-25` specification; the current specification is authoritative for anything changed since.